Trust workspace is what you select in Code, the part of Claude Desktop for software work, when you move to a new computer with Claude for Government. If you use Code, copy the folders you work in to the same place on the new computer, in addition to your exported zip file. Open each folder in Code and select Trust workspace. Do this before you import the zip file from Settings, under Import and export. The move works only if your organization allows it.